**Questions and answers: Claude in an investment firm's compliance function**

These answers follow Anthropic's guide "The AI investment firm".

*When an employee asks Claude "Can I trade this?", does Claude approve the trade?*

No. The decision belongs to the firm's pre-clearance system, which checks the restricted list and the holding-period rules. Claude's part is to relay the outcome to the employee and to log the exchange.

*Can that assistant help with anything besides pre-clearance?*

Yes. The guide says the same assistant can answer questions about the compliance manual, and that it cites its sources when doing so.

*How does the firm keep a record of what staff ask Claude and what Claude answers?*

Prompts and responses are captured in the firm's compliance archive. The firm can do this through its cloud logging or through Anthropic's Compliance API.

*Is there a plan condition on the Compliance API?*

The guide specifies that the Compliance API is on Enterprise plans.

*What does Claude do with marketing materials?*

It checks outbound decks and letters against the SEC Marketing Rule. The guide describes this as a first-pass check.

*How does Claude help the firm follow regulatory change?*

When a new regulatory release appears, Claude maps it to two things: the firm's compliance calendar and the policies that the release affects.